**Q: We're still on Claude Opus 4.6. Since it accepts `max` effort, can I drop one step to `xhigh` to save some tokens?**

No. Claude Opus 4.6 supports `max` but not `xhigh`, and the same holds for Claude Sonnet 4.6 and Claude Mythos Preview. Having both of these top levels of the effort parameter starts with Claude 4.7 and continues in later models. Outside that group, the three models just named are the only ones that offer `max`. On Claude Opus 4.6, then, `high` is the level to use below `max`; if you specifically want `xhigh`, you need a Claude 4.7 or later model.